While drafting an AI plan for her college, a provost notices that every page concerns students: what they may use, how they might cheat, what skills they need. Nothing addresses the instructors. Jeff Rubin of Syracuse University described this blind spot in Anthropic's customer Q&A about the university's adoption of Claude. "People are so focused on the students," he said, that they forget "we've got to educate the educators." He made the point while describing a former detractor who came around once she saw the effort was about educating her too. At Syracuse, that attention to teachers took the form of an educational series on changing assessment, along with Communities of Practice, which are open forums where faculty and staff discuss their concerns about AI.